A `[DEFAULT]` marker in an ai-governance-legal config shows a setting that the user was not asked about. Such markers come from the quick start path of `cold-start-interview`, the setup skill for this plugin in Anthropic's claude-for-legal repository, which limits its questions to regulatory scope and Part 0, meaning role, practice setting and integrations. Revisiting a single part takes `/ai-governance-legal:cold-start-interview --redo <section>`, and `/ai-governance-legal:cold-start-interview --full` can be run at any time to do the entire interview.